**Where an `elst_...` ID goes when downloading an eligibility list**

An ID of the form `elst_...` names a single version of an eligibility list in the Claude API. To get that version's file, a caller places the string in the URL between `/v1/user_profiles/eligibility_lists/` and `/content` and sends a GET request. That slot is the `eligibility_list_id` path parameter of Download Eligibility List, a beta endpoint limited to platforms with Anthropic's approval to call it.